How long should a model gateway's read timeout be once replies no longer stream to a self-hosted Claude Managed Agents server? It should equal the server's own timeout for model calls, and the gateway's proxies need the same value. On a server with default limits, that means 20 minutes. The server setting that holds this number is `limits.model_call_timeout`.